In the `supplier-quote-request` skill of Claude for Manufacturing, the roles are split: the skill recommends and the buyer selects. The plugin's `approval-gates.md` file sets the conditions for recording a supplier selection. The buyer must state it after the comparison of bids was on screen, must name a supplier that appears on that comparison, and must give a name to record it under. A selection is recorded only when all of these conditions are met.